**Decision guide: which Claude Code variable adjusts this session behavior?**

Match the need to the environment variable, then check the conditions.

**You want commands to keep starting from the same directory.** Choose `CLAUDE_BASH_MAINTAIN_PROJECT_WORKING_DIR`. After each Bash or PowerShell command in the main session, Claude Code goes back to the original working directory.

**You added a directory with `--add-dir` and want its instructions read.** Choose `CLAUDE_CODE_ADDITIONAL_DIRECTORIES_CLAUDE_MD=1`. Additional directories load no memory files by default. With the variable set, Claude Code loads four kinds from them: `CLAUDE.md`, `.claude/CLAUDE.md`, `.claude/rules/*.md` and `CLAUDE.local.md`.

**You want auto-compaction to happen sooner.** Choose `CLAUDE_AUTOCOMPACT_PCT_OVERRIDE` with a number from 1 to 100, the percentage of the auto-compact window at which compaction triggers. It is a tool for compacting earlier, because higher values stop at the window's default threshold. The setting reaches subagents as well as main conversations, works only in sessions that compact before the model's context limit, and makes the default window 1M on native 1M models outside cloud sessions.

**You see leftover or misplaced text in fullscreen rendering.** Choose `CLAUDE_CODE_ALT_SCREEN_FULL_REPAINT=1`, which redraws the whole screen every frame in place of incremental updates. For background sessions and agent view on Windows, Claude Code turns this on without being asked.

**Where should a choice live?** A shell variable lasts for one terminal session, and a settings file applies every time `claude` runs:

```json
{
  "env": {
    "CLAUDE_CODE_ADDITIONAL_DIRECTORIES_CLAUDE_MD": "1",
    "CLAUDE_AUTOCOMPACT_PCT_OVERRIDE": "50"
  }
}
```